The `ProcessEnvironmentWork` action is what AWS IAM checks when a client handles the work of a Claude Managed Agents environment on Claude Platform on AWS. It authorizes one `GET` route and four `POST` routes:

```text
GET  /v1/environments/{id}/work/poll
POST /v1/environments/{id}/work/{work_id}
POST /v1/environments/{id}/work/{work_id}/ack
POST /v1/environments/{id}/work/{work_id}/heartbeat
POST /v1/environments/{id}/work/{work_id}/stop
```

In order, these poll for work, post to a work item, acknowledge it, send a heartbeat for it and stop it. `GetEnvironment` authorizes none of the five, and neither does `UpdateEnvironment`.